**Two headers or three?**

Some requests in a Claude Managed Agents project need three headers, and others get by with two. Agent, environment and session requests go to beta endpoints, so they add `anthropic-beta` to the API key and `anthropic-version`. Requests that deal with files or skills skip the beta header, because the APIs serving them have left beta. Those are the Files API and the Skills API.

```
# Managed Agents session request
Authorization: Bearer <key>
anthropic-version: 2026-10-21
anthropic-beta: managed-agents-2026-04-01

# Files API or Skills API request
Authorization: Bearer <key>
anthropic-version: 2026-10-21
```